A pub-quiz company pays for quicker output in two places on Claude Opus 5: a live host that calls the Messages API on the Claude API, and a question-research agent in Claude Managed Agents. Both are moving to Claude Fable 5.2.

The setting involved is fast mode, `speed: "fast"`, and the two places get opposite treatment. In Claude Managed Agents, remove it. In Messages API requests, keep it only if fast mode is available for the target model, which holds for Claude Fable 5.2 on the Claude API.

Keeping it means re-baselining cost. Fast mode on Claude Fable 5.2 is $16 USD per million input tokens and $80 USD per million output tokens, against $10 USD and $50 USD on Claude Opus 5. The `fast-mode-2026-02-01` beta header is unnecessary for Claude Fable 5.2, though requests that still send it keep working.